**Q: So DoorDash asked its engineering managers to build an AI prototype on their own machines, right?**

The goal went further than that. Andy Fang, DoorDash's co-founder and CTO, told Boris Cherny in Anthropic's Office Hours interview that he set a goal for every engineering manager to try to ship production code. He excluded prototypes, because shipping one on a local setup is pretty easy. Managers were to go through "all the hoops at DoorDash" to get something merged in production and do it themselves. Fang said this opens their eyes in two ways: to the capabilities of the models, and to what is blocking the engineers on their team or keeping them from moving as fast as they ideally could.